The async-tool loop on the Claude API is a manual loop with one changed exit rule: a `stop_reason` of `end_turn` does not finish it while any call is running. An async tool is a slow tool call that your code answers right away with `status: "running"`. The loop stays alive past `end_turn` so that it can send that call's result. You have to write this loop yourself, since the SDK tool runner (beta) does not support async tools.